Meeting Memory by Grain is a plugin listed in the Claude marketplace, at claude.com/marketplace/plugins/meeting-memory-by-grain. According to its listing, the plugin takes Grain meeting recordings and turns them into five kinds of output: answers, follow-ups, prep, patterns and shareable work product. The recordings held in Grain are the raw material for each of these.